**Checks before automating Claude's settings in Slack**

An admin who wants scripts to read or change how Claude is configured in Slack channels and workspaces should confirm two things first. The organization has to be a Claude Enterprise organization, because availability stops there. The admin also has to accept a beta feature, since that is its current stage. The tool for this job is the Claude Tag API, and its beta header value is `experimental-claude-tag-2026-10-21`.